**Status of `budget_tokens` across Claude model generations**

`budget_tokens`, the fixed token budget for extended thinking in the Claude API, has two different statuses on recent models:

- **Removed:** Fable / Mythos 5/5.1/5.2, Opus 4.7 and later, Sonnet 5 and later. A request that sends it gets a 400 error.
- **Deprecated:** Opus 4.6 and Sonnet 4.6.

All of these models should use adaptive thinking, `thinking: { type: "adaptive" }`, in its place.